**Q: Okay, TestDino is connected to my coding agent and I'm staring at an empty chat. What sort of thing do I type?**

Type plain-language requests. The TestDino README offers example prompts for agents connected to the TestDino MCP server, including these:

```text
Show test runs from the last hour
List failed test cases from the latest run
Find flaky tests in TestDino from the last 3 days
Debug the failing test case "visual.spec.js" in TestDino
Create a manual test case in TestDino for checkout
List releases in TestDino for project xyz
Mark TC-156 as passed in RUN-12
Assign TC-156 in RUN-12 to alice@example.com
```

The first four look at runs, failures, flaky tests and one named failing case. The next two create a manual test case and list a project's releases. The last two act on a test case within a run, marking it as passed or assigning it to someone.